**Deferred tools are the exception to a fixed `tools` list**

A deferred tool is the one exception to the rule that changes to `tools` invalidate thinking on Claude models with preserved thinking. Any other tool that is added, changed, or removed in the `tools` parameter of a Claude API request makes the thinking already in the conversation invalid. The cause is position: `tools` comes before all of that thinking. A single reworded sentence in a tool's description counts as a change, so `tools` should be the same on every request.